**Installed Claude Code with `--ignore-scripts`, now no binary**

*Used `--ignore-scripts` out of habit. `claude` reports the native binary is missing. Do I have to start over?*

Not necessarily. `--ignore-scripts`, like some pnpm configurations, skips Claude Code's postinstall step (the script that replaces the placeholder `claude` with the native binary) while still downloading the platform package. You can reinstall without the flag, or run the script yourself. If your organization restricts install scripts, ask first.

For a local install, run this in the folder you installed to:

```bash
node node_modules/@anthropic-ai/claude-code/install.cjs
```

For a global npm install:

```bash
node "$(npm root -g)/@anthropic-ai/claude-code/install.cjs"
```